Reinstalling the standalone Claude Science app, or setting it up on a second computer, can't be done with a new download, because downloads of the Claude Science desktop app are no longer offered. An admin of a Team or Enterprise organization who gets such a request can point the member to Claude, where Claude Science now is, and to claude.ai/move-claude-science for adding saved work.